**Q: I'm laying out a page around the Zoom Meeting SDK's Component View. How small or large can each of the view types be?**

Each view type has its own range, according to the HD Video Resolution guide in the partner-built Zoom plugin (Anthropic's knowledge-work-plugins repository). Speaker view runs from a minimum of 240 × 135 to a maximum of 1440 × 810, at a 16:9 aspect ratio. Gallery view has a larger floor of 720 × 411 and tops out at 1440 × 720, and the guide also lists it as 16:9. Ribbon view shares the speaker minimum of 240 × 135 but has a maximum of 316 × 720, with a variable aspect ratio. Of the three, gallery view needs the most room at its smallest.